**No summary, no edits to the message list**

Every message stays where it was if a summary request comes back from the Claude Messages API without a compaction block. Picture a history of eight messages, five of them sent for summarizing: after such a response, all eight remain. An application detects the case by reading `stop_reason`, since any value other than `"compaction"` means no summary was produced. The check is identical to the one in the ordinary compaction loop and carries over to background compaction, the beta on select models (header `compact-2026-09-04`) that summarizes while the conversation continues.

```python
summary.stop_reason == "compaction"  # Python: False means keep history as is
```